**`external_key_changed`**

`external_key_changed` is an error code of the Claude API's External Keys endpoints, and it comes with HTTP status 409. It reports that the external key changed while the request was validating it. The caller should send the request again. The other three External Keys error codes use status 400 instead.

```
error_code: "external_key_changed"
```